# How to answer pending tool calls after reconnecting to a paused Managed Agents session

A session in Claude Managed Agents (beta) emits `session.status_idle` with a `stop_reason.type` of `requires_action` when a tool call still awaits your answer and the session has no other work. If your client disconnects during such a pause, follow these steps. The calls shown are from the Python SDK.

1. **Open a new stream, then list the history.** Use `client.beta.sessions.events.stream(session.id)` first and `client.beta.sessions.events.list(session.id)` second.
2. **Find the latest `session.status_idle` event.** Its `stop_reason.event_ids` lists the calls to answer.
3. **Drop calls that are finished.** Skip a call when its session thread has terminated. Skip it also when the thread already shows an `agent.tool_result` or `user.custom_tool_result` for the call that you did not send.
4. **Check for earlier approvals.** A call's `evaluated_permission` still reads `ask` after you have approved it. Search the session's events for your `user.tool_confirmation` before sending another.
5. **Answer what remains.** The session continues once every blocking call is resolved.

Two kinds of session add detail. With async tools, the agent can keep working while a call waits for you. The idle event may therefore arrive much later or not at all, and its list of IDs can be incomplete. Answer the calls in the history that still wait for you, and answer new calls as their events arrive. Several idle events can name the same call, so run each call only once.

In a multiagent session, the server cross-posts a subagent's blocking events to the primary thread.